**Adding a CA to an MCP tunnel: order and prerequisites**

Adding a CA is the task that makes your certificate authority (CA) active on a Claude Enterprise MCP tunnel that uses your own certificates. It comes before deploying any server certificate from that CA, since requests fail unless the CA is active on the tunnel. The task needs three things: OpenSSL 3, an Owner, and a `ca.crt` file. The CA behind that file must be dedicated to the tunnel and must meet the CA certificate requirements.